A campaign manager for tabletop role-playing games streams Claude's narration and lets it call a dice-rolling tool. Its PHP loop has grown separate buffers for text and tool arguments, plus variables for why the reply stopped and how many tokens it used.

None of that bookkeeping is needed. The Anthropic PHP SDK's `MessageAccumulator` takes the stream's events and produces the complete message, including the stop reason, usage and parsed tool input, so deltas (the streamed fragments) never have to be joined by hand.

```php
use Anthropic\Lib\Streaming\MessageAccumulator;

$accumulator = MessageAccumulator::forMessages();
foreach ($stream as $event) {
    $accumulator->accumulate($event);
}
if (!$accumulator->isComplete()) {
    throw new RuntimeException('The stream ended early');
}
$message = $accumulator->message();
```

Parsed tool input is empty when it was not valid JSON, so the dice tool's arguments are validated before it runs. Streams from `$client->beta->messages` use `forBetaMessages()`.